**Q: Can Claude for Financial Advisors tell me whether a family's accounts actually line up with what their estate plan says?**

The `titling-compare` component makes that comparison. It takes what a household's estate plan intends and sets it against how the household's accounts are actually titled and beneficiaried, that is, how each account is titled and which beneficiaries it names. The comparison goes row by row. You get back a comparison table plus the mismatches, sorted into categories. What to do about a mismatch is the advisor's call, since the Claude for Financial Advisors plugin is not investment, legal, or tax advice.